Every trial run at a 3D-printing service jumps straight to the allow page, so the developer never sees an account being created. She is using her everyday browser, which is logged in to the product, and her work email already has an account.

Checking sign-up from a connector, part of the signing in with Claude beta, on a test server takes two things:

* A browser that isn't logged in to the product. A logged-in person can be skipped directly to the permission screen.
* A Claude account whose email address has no account on the test server and is on the test app's **Test users** list.

Both conditions on the Claude account apply together. With that setup, she adds the test server to Claude as a custom connector while using that account, and the new-user path can run.